**Can I cache the summary that compaction produces?**

*Q: My Claude API chat app gets auto-generated conversation summaries back and resends them every turn. Can those be cached like other prompt content?*

Yes. Threshold compaction (beta, header `compact-2026-01-12`) has the Messages API summarize older context once input tokens reach a threshold, and it returns the summary as a `compaction` block. That block works with prompt caching. When you pass it back in an assistant message, put a `cache_control` breakpoint on the block itself, and the summarized content gets cached:

```json
{
  "role": "assistant",
  "content": [
    {
      "type": "compaction",
      "content": "[summary text]",
      "cache_control": { "type": "ephemeral" }
    },
    {
      "type": "text",
      "text": "Based on our conversation..."
    }
  ]
}
```

The value to use is `{"type": "ephemeral"}`, placed next to `type` and `content` on the `compaction` block.